**BlackRock Advisor Center plugin for Claude: five skills, correct?**

No, the BlackRock Advisor Center plugin in the Claude marketplace includes seven skills:

- `ac360-capability-router`
- `guided-benchmark-selection`
- `guided-portfolio-builder`
- `portfolio-observations-and-opportunities`
- `portfolio-review`
- `tax-and-capital-gains-analysis`
- `wealth-projections`

Six of them handle a particular kind of portfolio work: picking a benchmark, building a portfolio, going over opportunities, reviewing a portfolio, analysing capital gains distribution exposure and explaining projections. The remaining one, `ac360-capability-router`, routes Advisor Center workflow requests that belong in the web experience or that no other loaded skill or direct tool can complete.